A retry loop that catches every exception will repeat a call that failed because of a bug, not only a call that failed for a passing reason. To stop programming errors from being retried, the CLAUDE.md contributor guide in anthropics/anthropic-sdk-python tells authors of helpers not to catch the broad `Exception` class in such loops. What they catch instead comes from `lib/_retry.py` and is named `TRANSIENT_ERRORS`.